Legora's due diligence capability is aimed at transaction documents. According to Legora's Claude Marketplace listing, it lets users review those documents at volume and flag what needs a closer look. Due diligence is one of four things the listing says users can do with Legora, a legal work platform powered by Claude; the other three are legal research, contract review, and drafting.